# Troubleshooting: 400, 403 and 404 when downloading a plugin archive

This entry covers the Download Plugin Version Archive endpoint of Anthropic's Plugins API, available to Claude Enterprise organizations only: `GET /v1/organizations/plugins/{plugin_id}/versions/{version}/content`.

**Check the path first.** `plugin_id` must be a Plugin ID with the `plugin_` prefix, and `version` must be a Plugin Version ID with the `pluginver_` prefix. Replace `latest` with a real version ID, since this endpoint does not accept it.

**A 400 with `organization_id` in the query.** Look at the format of the value. The parameter takes an organization's UUID or its `org_`-prefixed ID, and anything else returns a 400.

**A 404 with `organization_id` in the query.** There are three known causes:

1. The named organization is not a child of the key's parent organization.
2. The Plugins API is not available in the named organization.
3. The key may not read other organizations. Only a `read:org_audit` or `read:compliance_org_data` key created for all of a parent's linked organizations can name a child. Every other key is limited to its own organization's ID.

**No `organization_id` in the query.** Leaving it out is not an option for a key that has no organization of its own. Such a key must always pass the parameter.

**A 400 or 403 with an error code.** Read `error.details.error_code` in the response body. This endpoint defines three values:

| `error_code` | HTTP status |
|---|---|
| `cmek_key_disabled` | 400 |
| `cmek_key_network_blocked` | 400 |
| `sandbox_egress_restricted` | 403 |

The general HTTP errors that any method can return also apply here.